**If our Bedrock Guardrail trips halfway through an answer in Claude Code, does the whole reply get wiped? I figured the user would see nothing at all.**

The reply isn't wiped. When an Amazon Bedrock Guardrail, Bedrock's content filtering feature, blocks a Claude Code response partway through, the text that has already streamed stays in place. The reply then ends with the message configured on the guardrail for blocked responses.

The user therefore sees a partial answer followed by the blocked-response message. That closing text comes from the guardrail's own configuration, so that is where you change its wording.